Midway through a maintenance window, the version bump for a pet-boarding platform's agent servers fails to complete. The on-call developer's instinct is to retreat to the old version right away.

With self-hosted Claude Managed Agents, the first move after a failed upgrade is to troubleshoot the upgrade, because it might still be possible to finish it. A rollback, meaning a return from the new release to the one that ran before, is intended for a different case: the upgrade causes a problem that can't be fixed.

Going back carries its own costs. The database migration can't be reversed, so a rollback either redeploys the old release on the migrated database, keeping every record, or restores the backup and loses everything written since the backup started. Either method also requires preparing the old release's configuration files first.